**Porting computer use from Bedrock to the Claude API or Google Cloud**

A computer use app on Amazon Bedrock may run with `computer_20251124` on Claude Opus 5.5, Claude Sonnet 5.5, Claude Fable 5.2 or Claude Mythos 5.2. After a move to the Claude API or Google Cloud, that tool is refused by all four; Fable 5.2 and Mythos 5.2 refuse it on any platform other than Bedrock. Falling back to `computer_20250124` fails everywhere on Sonnet 5.5, Fable 5.2 and Mythos 5.2. The fix is `computer_toolset_20260801`, the only option for both 5.5 models on those two platforms, and one the 5.2 models accept wherever computer use is offered.